**Seeing what a shell command changed on disk**

Noor lets Claude Code run formatters and code generators through Bash. After each one she compares files by hand to learn what was rewritten, because she wants that record no matter which permission mode she is working in.

Claude Code can record a diff of the files that changed while a Bash command ran, and `CLAUDE_CODE_BASH_EDIT_DIFF` controls it. The value `1` records the diff in every permission mode, which is what Noor needs:

```bash
export CLAUDE_CODE_BASH_EDIT_DIFF="1"
claude
```

Her colleague, who has no use for these diffs, sets the same variable to `0` to turn them off. In both cases the variable takes precedence over the `bashEditDiffEnabled` setting. It requires Claude Code v2.1.269 or later.